Skills, the folders of markdown that an agent reads on demand in Claude Code, made a large measured difference to Anthropic's internal analytics accuracy. Anthropic's data team reported in its June 3, 2026 article that without skills, Claude's ability to answer analytics questions accurately didn't exceed 21% on the team's evals. Adding skills raised accuracy consistently above 95% in aggregate, and regularly to around 99% in certain domains. These figures come from the team's own evaluations of its self-service analytics setup.